The tax-season-organizer skill in Anthropic's Small Business plugin simplifies federal income tax when only a rough estimate is needed. It tells Claude to apply a single effective rate, with 22% as the default for most small-business owners unless the user gives more information. Claude must note this assumption explicitly in its output. Like the skill's other rates, the figure belongs to its 2025 tax-year assumptions.